**I just want uploads on without writing an approval function yet. Can I pass null as a placeholder?**

*TypeScript, prototyping with Claude's browser toolset.*

It will construct, but the agent won't do anything. In this beta toolset, `file_upload` and `javascript_exec` are the gated members: both are disabled until you enable them, and enabling either with no `confirm` callable raises a configuration error from the constructor, in Python as well as TypeScript.

TypeScript's `confirm: null` avoids that error. The cost is that the SDK then refuses every call to every member, so `navigate` and `left_click` are blocked along with the upload you wanted.

Write a real callable that returns `true` to run a call and `false` to refuse it. Uploads that give a path or document ID are also refused until you supply a `filePolicy`.